Support tickets at a software consultancy are hard to compare because some Windows laptops connect to servers one way and some another. The desktop platform owner wants Claude Desktop to connect to every server with the same program.

The `sshTransport` setting, in Claude Desktop 1.52386.0 or later, selects one client for every host in SSH remote sessions.

| Value | Client that connects |
| - | - |
| Unset or `auto` | The platform's default |
| `system-openssh` | The device's OpenSSH client |
| `builtin` | The app's built-in SSH client |
| Any other value | The built-in client |

The last row deserves care. A misspelling such as `system-opensh` selects the built-in client, so he should check the value character by character. A change applies to new connections, and sessions that are already connected keep their client.